# Case study: the scope that went missing

A developer on self-hosted Claude Managed Agents was setting up a workload authorization grant (beta) for an MCP server protected by Keycloak. Grants need a vault credential of type `wag`. She piped the `auth` object into the `ant` CLI on standard input, saw no error, and then noticed that the response lacked the scope she had sent.

Some `ant` releases drop `scope` from standard input silently. The loss matters because `scope`, a space-separated list, is optional in general, and without it the authorization server's rules set the access. With Keycloak it must always be set.

A scope or tenant that is missing or `null` in the response calls for deleting the credential and adding it again. She did so with the `--auth` flag, naming both betas because `--beta` replaces the default:

```bash
ant beta:vaults:credentials create \
  --vault-id vlt_011CZkZDLs7fYzm3hXhGLUvx \
  --display-name Tickets \
  --beta managed-agents-2026-04-01,self-hosted-2026-12-01 \
  --auth '{type: wag, mcp_server_url: "https://mcp.example.com/tickets", scope: "tickets:read"}'
```

Her test run included two refusal checks, looked up by session ID in the servers' logs. An agent unknown to the authorization server, using the same entry and vault, must log `cause` `grant_refused` with `answer` `invalid_grant`. The allowed agent, using a test credential that adds only an existing scope it can't have, must log `grant_refused` with `invalid_scope`, unless the administrator confirms that the token was issued without that scope.

One check failed. She fixed the cause, waited 5 minutes, and reran every test in order in new sessions before letting agents rely on the grant.